To pick a model for a thrift store's listing writer, a developer builds candidate names with a nested loop that pairs every family name with every version number. The loop produces combinations such as `claude-haiku-5-6`, which is not among the supported models.

The families do not share one set of versions, so a fixed list works better. Alongside the Claude 4-series models, the Claude Messages API supports these fourteen:

| Family | Identifiers |
| --- | --- |
| Opus | `claude-opus-5`, `claude-opus-5-5`, `claude-opus-5-6` |
| Sonnet | `claude-sonnet-5`, `claude-sonnet-5-5`, `claude-sonnet-5-6` |
| Haiku | `claude-haiku-5-5` |
| Fable | `claude-fable-5`, `claude-fable-5-1`, `claude-fable-5-2` |
| Mythos | `claude-mythos-5`, `claude-mythos-5-1`, `claude-mythos-5-2`, `claude-mythos-preview` |

Opus and Sonnet use the suffixes `5`, `5-5` and `5-6`, while Fable and Mythos use `5`, `5-1` and `5-2`. Haiku has one entry here, and Mythos adds a preview model. The developer passes each identifier as the request's `model` value.